**Q: My assumption is that for a humanitarian group like Prosper Global, AI mostly means doing the same tasks a little faster. Is that how they see it?**

No. Nayid Orozco, Prosper Global's AI Solutions and Delivery Manager, told Anthropic that many sectors debate whether AI competes with people or just speeds up existing work, but that humanitarian work is different: "AI lets us do things we simply could not do before or were never going to be resourced to do—even though we knew they mattered." Orozco's example was synthesizing and drawing insight from large bodies of evidence and learning, which used to be out of reach in most cases. According to Orozco, Claude puts that within reach and lets Prosper Global take a real step toward being a learning organization.